**Pairs That Combine and Pairs That Don't**

Companies that reach Claude through a vendor's product, and apply to Anthropic from that vendor's link, often ask whether two things work together. Terms used below: EFS is Enterprise Frontier Safeguards (in beta); PHI is protected health information; a BAA is a Business Associate Agreement with Anthropic; Legacy ZDR is Legacy zero data retention; Covered Models are the models that require data retention.

- **EFS and the Cyber Verification Program:** these combine.
- **EFS and other Anthropic access programs:** some don't combine. List your organizations' programs for Anthropic support or your account team.
- **Covered Models and the vendor's Legacy ZDR:** these combine for an approved company's internal use, once the vendor has Legacy ZDR and has completed its own steps with Anthropic. This is the data retention exemption.
- **That exemption and Cyber Verification Program requests:** the exemption doesn't reach them.
- **EFS and HIPAA readiness:** an organization with HIPAA readiness on can't get EFS.
- **EFS and PHI on Claude Platform:** accepting the terms gives EFS only to organizations that process no PHI, with or without a BAA.
- **EFS and a BAA on Amazon Bedrock or Claude Models on Google Cloud (Google managed):** not currently available.
- **EFS alongside both a BAA and your own Legacy ZDR:** use EFS in a new organization, and don't confirm in the Verification Portal or to your account team that the current organization is free of PHI.
- **Enterprise Data Controls and requests through a vendor:** not covered. With EFS through a vendor, your company holds its own bucket and key, which the vendor helps set up, and your team reviews each Safety Case.